**Q: What exactly does `organization_sharing_change` measure on a folder move? Can I read it as who can open the folder now?**

No. In the Compliance API's `claude_artifact_folder_moved` activity (`GET /v1/compliance/activities`), it compares the highest access level that any folder containing the moved folder, directly or indirectly, gave the whole organization before and after the move:

- `gained`: none before, some after
- `lost`: some before, none after
- `raised` or `lowered`: a higher or lower level afterward
- `unchanged`: the same level, or none gave any

`unspecified` is listed too. The value follows the sharing saved on those folders, which can differ from who can actually open them, for example while sharing with the whole organization is turned off. The moved folder's own sharing isn't compared, and the field is absent when it could not be determined.